**Two different reasons for a cut-off answer**

A grant writer's drafting tool keeps stopping mid-sentence. Sofia, the developer behind it, responds to every such report by raising the output cap. That cured some cases and left others unchanged.

The Claude Messages API distinguishes two limits in the response's `stop_reason` field, which gives the reason the response stopped:

- `"max_tokens"`: the response reached the request's `max_tokens` limit or the model's maximum.
- `"model_context_window_exceeded"`: the model reached its context window limit.

Sofia should log which value appears. With `"max_tokens"`, the cap she set may be the cause, and raising the `max_tokens` parameter can help. Different models have different maximum values for that parameter, so the model's own maximum may be what was hit. With `"model_context_window_exceeded"`, the limit reached is the context window, which is separate from the `max_tokens` setting she has been adjusting.